**All generally available** is an option for custom roles in a Claude Enterprise organization, and by itself it isn't enough for Projects, the Claude Code feature where Claude coordinates related tasks as threads from one conversation. Projects are in beta, so a role that uses this option also needs the **Projects** permission turned on. The permission is in the role's Chat section at **Organization settings > Roles**.